**Which plugins have settings, and which are mandatory?**

An administrator preparing a setup checklist needs two lists: the Claude Code plugins that offer options for the user to fill in, and the ones the company insists on. She has been opening manifests one at a time. Two boolean fields in `claude plugin list --json` do the sorting.

`hasUserConfig` is present and `true` when a plugin loaded and its manifest declares `userConfig` options. It needs Claude Code v2.1.285 or later. A missing value is not proof that no options exist: the field is also absent for any plugin that failed to load, whatever its manifest says, so she checks `errors` as well.

`requiredByOrganization` is present and `true` for a plugin synced from claude.ai that the organization requires. It needs v2.1.335 or later. `claude plugin disable` fails for such a plugin.